**Scope of a session budget**

A session budget in Claude Managed Agents (beta header `managed-agents-2026-04-01`) is a per-session control. It caps the list cost of one run, counting the tokens of every thread in that session, and pauses the session with the stop reason `budget_reached` when the total reaches the cap. It does not bound an organization, a workspace, or a day of traffic. Spend limits already set at those levels still apply, and the session budget composes with them rather than replacing them.